**Q: Looking at the metadata JSON for a Claude project document from the compliance API, I see two IDs at the top. Which is the project and which is the document? And is the date there the creation time?**

In the response of `GET /v1/compliance/apps/projects/documents/{document_id}/metadata` (Claude API), `id` identifies the project document itself and is a tagged ID, in the style of `claude_proj_doc_abc123`. The other one, `claude_project_id`, tells you which project the document belongs to. The date field, `created_at`, is indeed the document's creation timestamp, delivered as a date-time string such as `2019-12-27T18:11:19.117Z`. Next to those you'll find `filename`, which is the document's filename. All four of these fields are strings.